**Locking down what a Claude Code dev container can reach**

*Can I block most outbound traffic from the container without breaking Claude Code?*

Yes. A dev container's outbound traffic, also called network egress, can be restricted to just the domains Claude Code needs. Those are the inference and authentication domains, listed under Claude Code's network access requirements. Claude Code also makes telemetry and error reporting connections, but these are optional and can be disabled. Setting `"CLAUDE_CODE_DISABLE_NONESSENTIAL_TRAFFIC": "1"` in `containerEnv` opts out of both, though it also disables the feature-flag evaluation that Remote Control and other features needing feature-flag fetching rely on. If you use remote MCP servers, allow their domains too.